**When people say adaptive thinking is "eligible" for data handling programs, which URL path does that actually cover?**

The one applicable endpoint listed is `/v1/messages`. Adaptive thinking, where Claude determines for each request whether to think and for how long, has its data handling eligibility stated for that path and no other.

Two things are covered there. HIPAA status is eligible. Zero data retention status is also eligible, though restrictions apply to Covered Models. Adaptive thinking is always on in Claude Managed Agents as well, but that availability is a separate matter: the endpoint list for the feature's HIPAA and zero data retention eligibility contains only `/v1/messages`.